Halfway through wiring an AI client to Zoom, a backend developer stops at the field that asks for a server address and wonders which one to paste in.

The zoom-mcp skill in the Zoom plugin for Claude (anthropics/knowledge-work-plugins) lists two for the hosted Zoom MCP server. MCP, the Model Context Protocol, standardizes how AI systems connect to external tools and data, and a transport is the channel that carries those calls.

| Transport | URL |
|---|---|
| Streamable HTTP (recommended) | `https://mcp-us.zoom.us/mcp/zoom/streamable` |
| SSE (fallback) | `https://mcp-us.zoom.us/mcp/zoom/sse` |

Because the plugin marks Streamable HTTP as the recommended transport, the developer enters the URL that ends in `/streamable`. The address ending in `/sse` is the SSE endpoint, and it serves as the fallback. Both URLs share the path segment `/mcp/zoom/`.